Claude Cowork, the Claude desktop app mode for delegating work, is a good fit for tasks where the value is in the doing, not just the thinking. Candidates include work that spans multiple tools, work that ends in a deliverable the user would otherwise assemble by hand, and work that comes around every week.